**Can someone just give me a curl command to disable a federation rule for a workspace?**

This calls the Claude API's Remove Federation Rule Workspace endpoint:

```bash
curl https://api.anthropic.com/v1/organizations/federation_rules/$FEDERATION_RULE_ID/workspaces/$WORKSPACE_ID \
    -X DELETE \
    -H 'anthropic-version: 2026-10-21' \
    -H "Authorization: Bearer $ANTHROPIC_API_KEY"
```

Set `$FEDERATION_RULE_ID` to the ID of the workload identity federation rule and `$WORKSPACE_ID` to the workspace you are disabling it for. Don't be misled by the name `$ANTHROPIC_API_KEY`: the Bearer value must be an OAuth access token with the `org:admin` scope, and Admin API keys are not accepted. You can get the token from `ant auth login --scope org:admin` or from a workload identity federation rule. The `anthropic-version` header is optional.